A `touch` command that carries an option, a glob, or a `timeout 5` or `LANG=C` prefix isn't approved automatically, even in a Claude Agent SDK session that auto-approves file operations. Neither is a write to a protected path, an `rm` or `rmdir` aimed at something Claude Code recognizes as a critical path, or work on a path that lies outside the working directory and the directories you added. These cases are the exceptions to the `acceptEdits` permission mode.